The `k12-check-for-understanding` skill from Anthropic tells Claude to keep the teacher posted as it works, in a sentence or two and in a teacher's words: the topic, the grade, what students will be asked to do and what the teacher is getting. The skill's machinery stays invisible. That covers its steps, lookups and connectors, learning components, the checks Claude runs, and file names and formats. The rule holds for every message, including progress notes.